# Picking an install route for the `ant` CLI

The `ant` CLI includes a prebuilt environment worker for self-hosted sandboxes in Claude Managed Agents (beta). The worker is the process that polls a `self_hosted` environment's queue and executes the agent's tool calls on your host. Three install routes exist, and the operating system narrows the choice.

| Route | Where it applies | Command |
|---|---|---|
| Install script | macOS, Linux, WSL | `curl -fsSL https://platform.claude.com/install/ant.sh \| sh` |
| Homebrew | macOS | `brew install anthropics/tap/ant` |
| From source | Go 1.26.11 or later | `go install github.com/anthropics/anthropic-cli/v2/cmd/ant@latest` |

**If you build from source,** the binary lands in `$(go env GOPATH)/bin`. When that directory is missing from your `PATH`, append it:

```bash
export PATH="$PATH:$(go env GOPATH)/bin"
```

**If you are on Windows,** open Windows Subsystem for Linux (WSL) and use the install script there. Signing in with the CLI inside WSL has a consequence: your code should also run inside WSL, which is how it finds that sign-in.

**If you use Homebrew on a Mac,** remember its limit. Homebrew can install `ant`, but a newer Bash installed the same way has no effect on the worker's bash tool, which always runs the system Bash 3.2 at `/bin/bash`. Agents that rely on memory stores need one more step, because the macOS host must be prepared for them first.

Whichever route you take, `ant --version` confirms the result.

A machine that will act as the worker host has two further requirements. It must be Linux or macOS, and `/bin/bash` must exist at that precise path. On the network side, outbound HTTPS is all that the worker needs.